A reconnect or a device change in a Zoom Video SDK Flutter app deserves handling as a first-class state transition. The app should also reconcile its subscribe and unsubscribe transitions across video, audio and share streams, and index what it knows about each participant by user/session IDs. This guidance on events and state comes from the 5-minute preflight runbook that the partner-built Zoom plugin provides in the anthropics/knowledge-work-plugins repository.